Before approving a new add-on for her team's tools, an engineering manager at a software consultancy wants to know exactly what comes inside it. Her developers have asked for Claude's help with DynamicWhere.ex, a .NET library for dynamic filtering, sorting, paging, joins and grouping on Entity Framework Core.

The DynamicWhere.ex plugin's listing in the Claude marketplace answers this under "What's included". It contains one item, labeled as a skill and named `dynamicwhere`. The skill is described as an API reference for the DynamicWhere.ex .NET library and its Policies packages. So the manager is approving reference material that covers both the main library and the Policies packages, and whose purpose, as the listing puts it, is to help Claude write correct C# and JSON for the library.